**Q: If I never set effort on Claude Fable 5.2, what level do I get? I'd guessed medium.**

You get `high`, which is the default effort level for Claude Fable 5.2 (`claude-fable-5-2`). Effort is the parameter that controls how deeply the model thinks, and adaptive thinking is always on for Claude Fable 5.2.

At `high` and above, Claude Fable 5.2 thinks before almost every reply, so expect that when you leave effort unset. Should easy requests run too slowly or cost too much, choose a lower effort level for those turns. When you rerun evals after moving from Claude Fable 5.1, use `high` as the starting point of your effort sweep.